Before starting deep debugging on a Zoom Video SDK integration, a developer can run a short check for the most common failures. The partner-built Zoom plugin for Claude, kept in Anthropic's `knowledge-work-plugins` repository on GitHub, provides one at `skills/video-sdk/RUNBOOK.md`. Agent skills have `SKILL.md` as their standard entrypoint, so this extra file presents itself as a recommended operational convention and not as something a skill must have. Its title is "Video SDK 5-Minute Preflight Runbook".